Nearly $700M in total giving across the Americas passed under the oversight of one philanthropy leader during a decade heading one of a major tech company's largest philanthropy teams. His view from the funder side is that program officers hold specific priorities and only "want to talk to you if you're in my area of interest." Broad outreach, Anthropic's case study notes, rarely leads anywhere. That leader is Justin Steele, who went on to co-found Kindora, a funder prospecting tool for nonprofits built with Claude.